Zoom's official Meeting SDK sample repositories, hosted under github.com/zoom, are listed in the Zoom plugin's `build-zoom-meeting-sdk-app` skill. The web entries are `meetingsdk-web-sample` and `meetingsdk-web` (npm), and the framework entries are `meetingsdk-react-sample`, `meetingsdk-angular-sample` and `meetingsdk-vuejs-sample`. The auth entry is `meetingsdk-auth-endpoint-sample`. Two Linux entries complete the list: `meetingsdk-headless-linux-sample` for headless use and `meetingsdk-linux-raw-recording-sample` for raw data.